**My `claude -p` job keeps getting tool calls denied, and I never set a permission mode. What's going on?**

Your run is probably in Manual mode. With Claude Code v2.1.302 or later, non-interactive `claude -p` runs start in Manual mode when nothing sets a permission mode. In a Manual mode `claude -p` run, a tool call that needs approval is denied unless something approves it, such as a `PermissionRequest` hook or a `--permission-prompt-tool`.

You can supply one of those approvers, or list the tools in `--allowedTools` so Claude can use them without a permission prompt. Another option is to set a different baseline for the session with `--permission-mode`:

```bash
claude -p "Apply the lint fixes" --permission-mode acceptEdits
```